`PUT /rest/api/3/webhook/refresh` extends the expiry of dynamic webhooks in Jira Cloud, the kind that OAuth2 and Connect apps register through the REST API. It is needed because these webhooks do not last indefinitely: they auto-expire after 30 days. Both the endpoint and the 30-day lifetime are recorded in the endpoint reference of the jira-api skill, which ships with the jira plugin in `anthropics/claude-tag-plugins`.

```
PUT /rest/api/3/webhook/refresh
```